**Decision Guide: Choosing a Quora Ads Optimizer Skill for an Account Question**

Quora Ads Optimizer - Automations.app is a Claude marketplace plugin made of skills, which are named components that each cover one Quora Ads task. Four of them fit the questions below.

**Does the account as a whole need a look first?** The skill for this is `quora-ads-account-review`, which audits Quora Ads accounts. Its description names three occasions for an audit: before reallocating budget, before diagnosing underperformance, and before onboarding a new advertiser.

**Is the doubt about bids, targets or pacing?** Diagnosing those three things is the job of `quora-ads-bidding-pacing`. It works under a stated limit, which is that its recommendations stay within the approved budget.

**Is it unclear which kind of targeting to use?** Turn to `quora-ads-contextual-targeting`. It helps choose among three Quora options: Question Targeting, Topic Targeting and Keyword Targeting. The same skill separates contextual reach from interest and history.

**Are the conversion numbers in question?** Measurement belongs to `quora-ads-conversion-measurement`, which reviews Quora Pixel and CAPI measurement. Its review also takes in event mapping, deduplication, consent and conversion attribution.

| Concern | Skill | Action |
|---|---|---|
| Whole account | `quora-ads-account-review` | Audits |
| Bids, targets, pacing | `quora-ads-bidding-pacing` | Diagnoses |
| Targeting type | `quora-ads-contextual-targeting` | Helps choose |
| Conversion data | `quora-ads-conversion-measurement` | Reviews |